**When roadmap-update recommends Now/Next/Later**

The roadmap-update skill in Anthropic's Product Management plugin calls Now/Next/Later, a format that sorts work into committed, planned and directional groups, "the simplest and often most effective roadmap format". Its guidance on when to use it is "Most teams, most of the time." The skill adds that the format is especially good for communicating externally or to leadership, because it avoids false precision on dates.